`libvideosdk.so` is the native Zoom SDK library at the base of the Linux Qt architecture in the Zoom plugin's SDK wrappers guide (anthropics/knowledge-work-plugins). It handles video and audio processing as well as network communication. The layer above it is a Qt application written in C++, built with Qt Widgets or QML and using signals and slots for events, which reaches the library through direct C++ calls.